**All reviewed actions blocked, or the model choice ignored**

If Auto mode in Claude Desktop on 3P blocks each action that Claude Code's built-in safety check reviews, one cause is a classifier model ID that the provider refuses. A wrong ID can also simply be ignored, which happens when Claude Desktop recognizes that it isn't the provider's ID for an Anthropic model. Entering the Claude API's ID on an Amazon Bedrock deployment is one such case. Both outcomes trace back to the value of `autoModeClassifierModel`, which needs the provider's own ID for an Anthropic model that it serves.